Prompt engineering techniques is the third module of "Claude with Google Cloud's Vertex AI", a Claude Academy course. It starts with a lesson titled Prompt engineering and then teaches four techniques, one lesson each: Being clear and direct, Being specific, Structure with XML tags and Providing examples. The Quiz on prompt engineering techniques wraps up the module.